Default effort is the value the effort parameter takes on the Claude API when a request does not set it. Effort steers adaptive thinking, the mode in which the model decides how much to think. The default is `high` on Claude Opus 4.7 and Claude Fable 5.2. It is `medium` on Claude Opus 5.6, Claude Sonnet 5.6, and Claude Haiku 5.5. A model for which Anthropic lists no default effort value does not support the effort parameter at all.